**Is the standalone Claude Science app still a thing?**

*A colleague recommended the Claude Science desktop app to me a while back. I finally have time to try it, but I can't tell if it still exists as its own program.*

It no longer does. The standalone Claude Science desktop app has closed, and Claude Science is now in Claude itself, so Claude is the place to use it. Access to the separate app ended on December 16, 2026 for Pro, Max, Ultra and Team plans, and on January 8, 2027 for Enterprise plans.

If your colleague has work saved in the old app, pass this along: that work won't be deleted, but it won't move automatically either. It has to be added to Claude at claude.ai/move-claude-science.